**Citation interfaces for Claude**

A citation interface is the part of an application that displays the references returned by Claude's citations feature, for instance in an application using Claude on Google Cloud's Vertex AI. The developer can place numbered references in the response text and link each to detailed citation information. Hovering over or clicking a number shows the user exactly which document and pages Claude referenced, which helps with verifying the information.